**Which problems are Claude Tag Bundles meant to solve? Short list, please.**

A Bundle is a named set of access, with optional instructions, that you attach to Slack channels or workspaces. It fits four situations:

- Claude should have identical access in several channels, or throughout a workspace.
- A pipeline hands teams their tools.
- Access that you previously gave a channel or workspace has to be taken back.
- The instructions that go with a set of tools need updating.

One nearby case doesn't call for a Bundle: when a single channel or workspace just needs instructions, change its Claude Tag settings. The Claude Tag API that handles Bundles is in beta and open to Claude Enterprise organizations only.